**All I stored was a session ID. Can I look up that Claude Managed Agents session's state and usage later from TypeScript?**

The ID is enough. Pass it to `client.beta.sessions.retrieve`, a beta method in the TypeScript SDK (`@anthropic-ai/sdk`), and you get the session's details back. Those details include `status` and `usage`.

```typescript
import Anthropic from "@anthropic-ai/sdk";

const client = new Anthropic();

const session = await client.beta.sessions.retrieve("sesn_011CZxAbc123Def456");
console.log(session.status, session.usage);
```

The string `sesn_011CZxAbc123Def456` is an example session ID, so swap in the `id` of the session you made with `client.beta.sessions.create`. One practical use is checking whether `session.status` equals `"terminated"` in code that reconnects to the session's event stream.